**Who can use `/lgtm` or lead a group in MCP**

Using a shortcut review command like `/lgtm` on a pull request, triaging in the GitHub organization, opening PRs in restricted repositories, and being assigned issues or PRs all become available at the same rung of the Model Context Protocol (MCP) project. That rung also brings a roster listing and eligibility for Working Group Lead or Interest Group Facilitator. Its holders are expected to answer assigned work, keep to the code of conduct and community guidelines, go on contributing in good faith, and onboard newcomers where they can. SEP-2148, the Final MCP Contributor Ladder dated 2026-01-15, names this role Member.